**What `ANTHROPIC_GOOGLE_CLOUD_WORKSPACE_ID` replaces**

`ANTHROPIC_GOOGLE_CLOUD_WORKSPACE_ID` takes the place of the `workspaceId` argument in the following call from the Anthropic PHP SDK, in which `$workspaceId` is the application's workspace ID:

```php
$client = new Anthropic\GoogleCloud\Client(workspaceId: $workspaceId);
```

Setting that environment variable and passing the argument are the two options for `Anthropic\GoogleCloud\Client`. The class serves Claude Models on Google Cloud (Anthropic managed), is in beta, and requires `google/auth` as a soft dependency.